**Q: Four breakpoints in Claude prompt caching. What gets reused after which change?**

Assume a Messages API request with `cache_control` breakpoints on four segments in this order: tools, system instructions, RAG (retrieved knowledge base) documents, and conversation. Reuse depends on what you touch:

- Append a new turn and leave earlier content as it was: all four segments are reused.
- Update the RAG documents with the same tools and instructions: the first two segments, tools and instructions, are reused.
- Change the conversation with the same tools, instructions and documents: the first three segments are reused.

All three cases follow from one rule. A change invalidates its own segment and everything after it, while earlier segments stay valid.